**Claude's speaking pace on my phone doesn't suit me. Where do I change that, or the voice itself?**

Both are set from inside the conversation. In the Claude mobile app for iOS and Android, start voice mode (the beta feature for spoken conversations, available on all plans) and, while chatting with Claude, tap the settings button in the bottom left corner. Then tap the voice and the pace you want.

The route differs on the web and desktop, where you change the voice by going to **Settings > General** and scrolling to **Voice settings**.